# Annotated Config: A YAML Inventory Entry for Claude Sonnet 4.6

Teams that reach Claude through several clouds often keep a model inventory. The key names below are this team's own, while the values are the published ones for Claude Sonnet 4.6.

```yaml
model_ids:
  claude_api: claude-sonnet-4-6
  claude_platform_on_aws: claude-sonnet-4-6
  microsoft_foundry: claude-sonnet-4-6
  google_cloud_google_managed: claude-sonnet-4-6
  google_cloud_anthropic_managed: claude-sonnet-4-6
  amazon_bedrock_runtime: global.anthropic.claude-sonnet-4-6
max_output:
  messages_api_sync: 128K
  message_batches_api_beta: 300K
  batch_beta_header: output-300k-2026-03-24
words_per_1m_tokens:
  current_tokenizer: 555k
  models_before_opus_4_7: 750k
```

**`model_ids`.** There are six rows because the model ships on six platforms. Google Cloud appears twice, since Claude Models on Google Cloud comes in a Google managed and an Anthropic managed form. AWS also appears twice, and its rows differ. Claude Platform on AWS keeps the plain ID, whereas Amazon Bedrock alone needs the `global.anthropic.` prefix. On Bedrock, Sonnet 4.6 sits on the `bedrock-runtime` endpoint and is reached with the InvokeModel or Converse API.

**`max_output`.** One number would be misleading. A synchronous Messages API call can return at most 128K tokens from Sonnet 4.6. The 300K figure applies only to the Message Batches API, and only when the beta header is sent.

**`words_per_1m_tokens`.** The team's editors think in words, and the conversion depends on the tokenizer, the component that divides text into tokens. Claude Opus 4.7 introduced the current tokenizer, on which 1M tokens is about 555k words or 2.5M Unicode characters. Models before it fit about 750k words in the same count. For smaller windows, 200k tokens is roughly 150k words. All of these conversions are approximate.